A developer at a shipping company is building a bot that sends chat messages in Zoom to the dispatch team. He needs a credential for the bot and wonders which request produces it.

The answer is Zoom's Client Authorization flow, which uses the `client_credentials` grant. According to the zoom-oauth skill of the partner-built Zoom plugin in anthropics/knowledge-work-plugins, this flow is for chatbot message operations only. The app identifies itself with its Client ID and Client Secret, Base64-encoded in a Basic header:

```bash
POST https://zoom.us/oauth/token?grant_type=client_credentials

Headers:
Authorization: Basic {Base64(ClientID:ClientSecret)}
```

Zoom answers with a bearer token whose scope is `imchat:bot`:

```json
{
  "access_token": "eyJ...",
  "token_type": "bearer",
  "expires_in": 3600,
  "scope": "imchat:bot",
  "api_url": "https://api.zoom.us"
}
```

Because the flow covers chatbot messages only, any other Zoom work in his project needs a different authorization flow.